**Telling a harness failure from a failing grade**

*Zero in the score column. How do I know whether my Claude app answered badly or the eval never got a fair run?*

Look where the runner records failures: a per-case error field, or a separate errors sidecar, depending on the runner. A zero has two possible origins. It may be a grader verdict, where the output was judged and earned nothing, or a harness error, where the eval machinery itself failed. `/claude-api hillclimb` has you classify every zero-scoring baseline case as one or the other, with no sampling. Cases that turn out to be harness errors are excluded from the scored denominator, the count the score is computed over. Finish this triage before round 1.